**Auditing volumes on a Claude Enterprise MCP tunnel deployed with Docker Compose. What should the proxy container be able to see?**

Exactly three files, each bind-mounted read-only: its config, the server certificate and that certificate's key. `mcp-proxy` must not read the certificate authority (CA) key or the connect token, so flag any mount that exposes more of the `data` directory.

```yaml
    command: ["-config=/etc/mcp-gateway/config.yaml", "-tunnel-domain=${TUNNEL_DOMAIN:?}"]
    volumes:
      - {type: bind, source: ./config/mcp-proxy.yaml, target: /etc/mcp-gateway/config.yaml, read_only: true, bind: {create_host_path: false}}
      - {type: bind, source: ./data/tls.crt, target: /data/tls.crt, read_only: true, bind: {create_host_path: false}}
      - {type: bind, source: ./data/tls.key, target: /data/tls.key, read_only: true, bind: {create_host_path: false}}
```

The `-config` argument points at the path where `./config/mcp-proxy.yaml` is mounted, and `-tunnel-domain` takes its value from `.env`.